Tomás owns a public API and is drafting a check that asks whether a pull request breaks existing clients. His first draft answers `true` or `false`, and it has a second answer named `severity` with values such as `Very-High`. He is writing a custom classifier for Claude Approvals, which is in public beta for Team and Enterprise organizations, and the draft breaks several naming rules for `outputs` in `def.yml`.

Output names and values use only lower-case letters, digits, and `_`. No output may be named `severity`. The words `true`, `false`, `error`, `incomplete`, and `complete` can't be values. The words `"yes"` and `"no"` are allowed but need quotes. His corrected version reads:

```yaml
outputs:
  breaking: { type: criteria, values: ["yes", "no"] }
  impact: { type: ordinal, values: [low, high, very_high] }
```